**Q: I'm using the Claude Code Migration Kit for the first time. I assumed it's enough to tell the agents in the prompt not to run builds or other costly commands. Is that how it works?**

It isn't. The kit bans expensive operations by configuration rather than by request. You, the human, copy `templates/settings.json` to the target repo's `.claude/settings.json` before running prompt 03. The timing matters because Step 2's pilot, the trial run of the production pipeline, needs the denies (the bans in that file) to be live. Those denies stay active through Step 4, which is prompt 05, and the test denies are re-activated for Step 6's fix loops. The details are in `templates/settings.README.md`.